Peek is the part of Claude Code's agent view that shows a session's last turn when the user selects that session. Agent view, introduced by Anthropic on May 11, 2026, also accepts inline replies: if the selected session is waiting on a decision, the user answers right there and the session picks back up, with no need to leave agent view.